**Using `/model` to recover from an unavailable model on Amazon Bedrock**

`/model` opens Claude Code's model picker, and it is the fix when a request fails because the session's model is unavailable on Amazon Bedrock. Run the command, highlight a model that your account can use, and press `s`. That key switches the current session to the highlighted model. Note how the error can be labeled: a `403` response is displayed as "AWS authentication failed".